**Our eval checks whether the Claude agent runs the test suite before committing. Agents that test write better code, so that's a good target, yes?**

Only if running tests is the outcome you want to improve. If your goal is working code, the eval is scoring a behavior that you assume correlates with the goal, which is a pitfall in hill-climbing (changing the app and rerunning a fixed eval to move its score). The rounds could raise the test-running rate without showing whether the code improved. The `/claude-api hillclimb` flow says to make the eval measure the outcome itself. A proxy is acceptable when the real outcome is too expensive to measure every round, if you declare it up front and run the winner once on the real eval.